`tpc` is the claim in a Zoom Video SDK JSON Web Token that holds the topic, meaning the session name. Its value can be any string the developer chooses. The authorization reference in the partner-built Zoom plugin for Claude gives `"room-123"`, `"consultation-abc"` and `"game-lobby-5"` as examples. All users who join with the same `tpc` value join the same session.